`output_config.format` is the Claude API request field that holds the schema for JSON outputs, part of structured outputs. It also interacts with prompt caching. Changing its value invalidates any prompt cache for that conversation thread. An application that switches from a contact schema to a report schema partway through one conversation, for example, loses that thread's cache at the switch.